Deciding how coverage should change involves four factors in the Rootly plugin for Claude: the schedule, workload, expertise, and explicit availability. The skill that weighs them to recommend coverage changes also answers lookups about Rootly coverage and a person's own shifts, and it prepares handoffs between shifts. Among the plugin's seven skills, this is the one named on-call.